**I ran `export ANTHROPIC_API_KEY="your-api-key"` with my real key. That's enough for cURL to authenticate with the Claude API, isn't it?**

The export only stores the key in your shell. Your request still has to send it, and the place for it is the `x-api-key` header, which is how a cURL or raw HTTP request authenticates with the Claude API. Reference the variable in that header:

```bash
curl https://api.anthropic.com/v1/messages \
  -H "Content-Type: application/json" \
  -H "x-api-key: $ANTHROPIC_API_KEY" \
  -H "anthropic-version: 2026-10-21" \
  -d '{
    "model": "claude-opus-5-6",
    "max_tokens": 16000,
    "messages": [{"role": "user", "content": "What is the capital of France?"}]
  }'
```

If your key is scoped to the whole organization, the request also needs `anthropic-workspace-id` with a `wrkspc_...` value. Admin API requests refuse that extra header.